The price in yesterday's generated quote looks wrong, and Hana, who maintains the quoting pipeline for a logistics firm, wants to see exactly what each helper agent handed to the lead agent. The run has already finished.

Claude Managed Agents (beta) lets her list a session's events afterwards. Subagents report to the coordinator agent via `send_to_parent`, and those raw payloads appear as `agent.thread_message_received` events. So does the guidance from the advisor, the model a coordinator can consult mid-turn. She joins the text blocks of each event's `content` with the Anthropic Python SDK:

```python
BETAS = ["managed-agents-2026-04-01"]

def text_of(content):
    return "".join(b.text for b in content if b.type == "text")

for ev in client.beta.sessions.events.list(session.id, limit=1000, betas=BETAS):
    if ev.type == "agent.thread_message_received":
        body = text_of(ev.content) or "[redacted]"
        print(ev.from_agent_name, body)
```

Advisor content can be withheld, so the joined text may be empty. The `or "[redacted]"` fallback handles that case.